"Secure the Advantage: A CISO's Guide to Agentic AI" includes a topic that Anthropic labels "Where your peers are landing". In it, the webinar covers what chief information security officers (CISOs) who are already deploying agentic AI at enterprise scale are prioritizing. It also takes up the patterns that separate thoughtful rollouts from the ones generating incidents.